**OpenTelemetry API errors and quoted conversation text**

OpenTelemetry API errors from Claude Code were changed in version 2.1.359, released January 5, 2027, to drop any text that they quote from the conversation. There was one exception. If your settings record prompts, replies and tool content, the quoted text is not left out of those errors.